A saved file location or a browser failure message may contain backslashes or double quotes. When reporting a download through the `browser_state` block of the Claude API's browser use tool (`browser_toolset_20260801`), leave those characters without any escaping meant for display. Turning the entry into a line of text for Claude, the API surrounds the value with double quotes and escapes both characters itself. This handling applies to three download fields in `state_changes`: `url`, `path` and `error`.